**I queue failed workspace limit updates and replay them later. A teammate says the replay undid her edit. Aren't these retries supposed to be safe?**

Both things are true. In Claude Platform's Rate Limits API, every entry in a Set Workspace Rate Limits request sets or clears an absolute value, so sending it twice leaves the named limiter types where sending it once would. That makes a retry safe.

The resend also replaces any change that someone else made in between to the limiter types it names. If your queued request sets `requests_per_minute` to 2,000 and she later set it to 1,200, the replay puts it back to 2,000. Limiter types that the request doesn't name keep their current values, so keep each request to the types you intend to change. This endpoint isn't available on Claude Platform on AWS.